**Troubleshooting: Claude doesn't have my MCP server's tools in Claude Code**

**Symptom.** `claude mcp add` printed a line starting with `Added` and another starting with `File modified:`, yet Claude lacks the tools of your MCP (Model Context Protocol) server during a session.

**Why the output didn't warn you.** `Added` reports that the server's start command was saved to the file named on the `File modified:` line. Claude Code didn't run the command, so a wrong path goes unnoticed at that stage.

**Check 1: the scope.** Without `--scope`, the server is saved for you alone and for the project you were in. Your other projects and a teammate's clone don't get it.

**Check 2: the status.** Run `claude mcp list`, which attempts a connection to every server:

- `✔ Connected`: started and ready to use.
- `✘ Failed to connect`: didn't start.
- `⏸ Pending approval`: a project server from the repository's `.mcp.json` that you haven't approved yet.

Inside a session, `/mcp` marks connected servers ✔ and failed ones ✘.

**Check 3: the real error.** The list gives no cause. With a wrong path, the server's line ends in `✘ Failed to connect — CONNECTION_CLOSED: Connection closed`. Run the start command directly, meaning the part of your `claude mcp add` command after the lone `--`. For a Python server:

```bash
uvx --from "mcp[cli]==2.4.0" mcp run /path/to/server.py
```

A missing file produces `File not found: /path/to/server.py`.

**Check 4: the starting folder.** For a project-scope server started with `uvx` and a relative path such as `path/to/server.py`, launch `claude` from the repository's root folder. From a subfolder, Claude Code looks for the path inside that subfolder and the connection fails. Confirm too that uv is installed and that any API the server calls is running.